**Your KMS key is registered; now assign it to a workspace (Claude Platform on AWS)**

Registration and attachment of an AWS KMS key are separate steps on Claude Platform on AWS. For the second step, go to the Data retention page in the Claude Console and use the dropdown menu at the top to choose the workspace that should get the key. With that workspace selected, pick the registered key under **Encryption key**.